Deciding what to build and how to structure it before any code exists is the purpose of chat-based planning, a capability that Lovable introduced after its first release. The original version of the app-building product simply carried out the instructions it received. According to Anthropic's case study, the maturing planning layer made the product feel like a partner, and CEO Anton Osika described the company coming to view Lovable "more as a co-founder than an AI software engineer."